A harbor pilot-scheduling tool shares its Kubernetes cluster with billing jobs and dashboards, and its developer wants Anthropic to recognize just the pod that writes shift briefings. On the Claude API this is the job of a federation rule, the Workload Identity Federation (WIF) resource that decides which cluster-signed tokens are accepted. Its `match` block checks two values. `subject_prefix` is compared with the token's `sub` claim, which Kubernetes writes as `system:serviceaccount:<namespace>:<service-account>`. `audience` should repeat the audience set on the pod's projected service account token.

For a pod running as `inference-worker` in namespace `inference`:

```json
"match": {
  "subject_prefix": "system:serviceaccount:inference:inference-worker",
  "audience": "https://api.anthropic.com"
}
```

Spelling out both the namespace and the service account name keeps the rule as specific as this workload allows, which is what Anthropic advises.